A property manager writing a script for tenant letters wants the mailing address split over several lines and the whole letter in one consistent typeface. The `docx-js.md` tutorial in the resume-generator demo of anthropics/claude-agent-sdk-demos sets rules for the `docx` JavaScript library that cover both. Never use `\n` for line breaks; use a separate Paragraph per line. Always put `TextRun` objects in a Paragraph's `children` rather than using a text property directly on the Paragraph. Always set a default font through `styles.default.document.run.font`, with Arial recommended, and use custom styles for visual hierarchy.

```javascript
const doc = new Document({
  styles: {
    default: { document: { run: { font: "Arial", size: 24 } } } // 12pt default
  },
  sections: [{ children: [
    new Paragraph({ children: [new TextRun("Line 1")] }),
    new Paragraph({ children: [new TextRun("Line 2")] })
  ] }]
});
```

The tutorial marks `new TextRun("Line 1\nLine 2")` as wrong.